**Who decides when the advisor is consulted, and why the call has no arguments**

In the Claude API's beta advisor tool, the moment of consultation is chosen by the executor, the faster model working on the task, in the same way it chooses when to use other tools. It writes no question or summary for the stronger advisor model, since gathering context is handled by the server. The call therefore shows up with an empty `input`, in a `server_tool_use` block whose `name` is `"advisor"`.